**Q: My skills load fine in Claude Code after `claude mcp add`, so they pass all the limits, right?**

That test doesn't show it. For an MCP server added directly, such as with `claude mcp add`, Claude Code skips two sets of checks, and you have to check both yourself:

* **Frontmatter**: the `SKILL.md` frontmatter is limited to 32 KiB as JSON.
* **Limits on scanned skills**: all listed files returned in less than 55 seconds in total; no archives, compiled or minified code, or system files such as `.DS_Store`; paths within 400 bytes and 10 segments, using letters, digits, `.`, `-`, and `_`.

The second set matters for directory connectors, and for custom connectors in Enterprise organizations that have security scanning turned on.